**FSIG's default approach to a problem**

The Financial Services Interest Group (FSIG) of the Model Context Protocol (MCP) community works through problems in a default order. It begins by identifying how existing MCP primitives, together with industry patterns that can be shared publicly, address the problem. Any protocol gap still unresolved after that step is brought to the appropriate MCP Working Group (WG).